The Claude Ultra plan includes 10 times the Pro plan's usage every week, but it is not unlimited. It has two weekly limits: one usage limit that applies across all models, and a separate weekly limit for Fable. Anthropic may also apply additional usage limits at its discretion to manage capacity and ensure fair access.